**Our backend is Go, with some PHP and shell scripts. How does each one start a Managed Agents session?**

A session is what replaces your own agent loop in Claude Managed Agents (beta). It stores the history server-side while you send and receive events. The call that creates one, by language:

| Language or tool | Call |
| --- | --- |
| Go | `client.Beta.Sessions.New()` |
| PHP | `$client->beta->sessions->create()` |
| CLI | `ant beta:sessions create` |
| curl | `POST /v1/sessions` |
| C# | `client.Beta.Sessions.Create()` |
| Java, Rust | `client.beta().sessions().create()` |
| Python | `client.beta.sessions.create()` |

Go is the odd one out among the SDKs, with `New` where the others say create. In Python, the call references an agent and an environment that you created earlier:

```python
session = client.beta.sessions.create(
    agent={"type": "agent", "id": agent.id, "version": agent.version},
    environment_id=environment.id,
)
```